Halfway through setting up a new machine, a freelance web developer named Ingrid tries to install Claude Code with npm, and the command stops with EACCES, a permission denied error. Her habit is to put `sudo` in front of the command and try again.

That habit is the wrong move here: do not use sudo. For Claude Code, this failure usually means that the install was run with sudo or that the global npm directory is owned by root. Ingrid has two proper fixes. One is to use the native installer in place of npm:

```bash
curl -fsSL https://claude.ai/install.sh | bash
```

The other keeps npm and changes its prefix:

```bash
npm config set prefix ~/.npm-global
```

If she picks the second fix, she must also add that location's bin directory to her PATH, so that her shell can find the installed command.